**A `503` without `retry-after` is not a refusal**

Imagine that refreshing a Linked billing customer's token (Claude Platform OAuth, beta) returns `503` with `"type": "error"` at the top level of its JSON body but no `retry-after` header. That response is treated like every other `5xx`: the refresh might have worked. The same applies when the header is present and the body mark is missing. Status, body mark and header must all appear before the response counts as a refusal that revoked nothing. Anthropic's Python sample computes this in `is_lost()`, where `error_body()` parses the JSON:

```python
refused = (
    response.status_code == 503
    and error_body(response).get("type") == "error"
    and "retry-after" in response.headers
)
return not refused
```